**I'm the Owner of our Claude Team workspace. Can I set up the Microsoft 365 connector by myself, or do I need IT?**

That depends on whether you also hold a Microsoft role. Setup of the Microsoft 365 connector involves two roles. The first is on the Claude side: on Team and Enterprise plans, an Owner or Primary Owner adds the connector and sets limits on its tools. The second is in Microsoft Entra: on every Claude plan, a Global Administrator has to approve the connector for your tenant, which is your organization as it exists in Microsoft Entra. One person is allowed to fill both roles, so if you're both a Claude Owner and an Entra Global Administrator, you can finish alone. Otherwise, you'll need your Global Administrator for the approval.